Kenji, an analyst on an infrastructure team, tries to reconcile Claude Code's cleanup totals with a before-and-after file count from a workstation. The reported numbers come out lower than his count, and he also wonders why "kept" files never drop to zero.

Two attributes of the `claude_code.retention_sweep` OpenTelemetry event (Claude Code v2.1.227 or later) are minimums, not exact tallies.

`artifacts_deleted` totals the items the retention sweep removed across the data directories it covers, session files included. It runs low because some sweeps record an entire removed directory tree as a single item, and a few cleanup passes add nothing to the counter.

`files_retained_fresh` counts files that were inspected and left alone because they're still inside the `cleanupPeriodDays` window. Only per-file sweeps contribute to it, so it is a floor too. A nonzero value there is the normal steady state, not a fault.